**Q: I've estimated jobs for years. When the claude-for-manufacturing plugin builds a quote, where do machine hours come from first?**

The `quote-build` skill derives them from two tabs of the consolidated dataset before it ever opens a model. `routings` has one row per part, revision and operation and joins on part. `operation_actuals` has one row per production work order and operation and joins on production work order and part. The order matters: when a current-revision routing or a trustworthy set of actuals exists, the design step becomes a cross-check instead of the basis for the quote. Both tabs identify operations by `op_seq`, numbered as the originating system numbers them.